**Hooks and tool rules in Claude Duet for Mac**

Hooks aren't a supported way to restrict computer use or folders in Claude Duet for Mac. Rules written for other tools, such as Read, don't apply to either feature. Computer use is the beta feature in which Claude sees, clicks, and types in allowed apps, and folders let Claude search and read files in folders a member adds. On Team plans and on Enterprise plans (private beta for the Mac app), both follow the organization's Computer use setting for Claude Desktop.